Fatima clones her gitlab.com projects over SSH and is already signed in to the GitLab CLI, `glab`. She wants Claude to open merge requests, GitLab's name for pull requests, and wonders what else she must configure.

Claude Code's `/ship` command does the opening. On gitlab.com, bitbucket.org, and Azure DevOps it needs a saved sign-in, usually a token, and that holds for SSH remotes as much as HTTPS ones. The first step is simply typing `/ship`. If git already has a sign-in that the host accepts, `/ship` can commit, push, and open the pull request right away. It can also use Fatima's existing `glab` sign-in to open the merge request.

One exception applies on these hosts: with a Claude API key, a cloud provider such as Amazon Bedrock, a Claude apps gateway, or a HIPAA-ready organization, `/ship` doesn't push for her.